**How snoozing a spend limit appears in the Compliance API**

Snoozing an org-level spend limit, removing the snooze and changing the limit's amount all produce the same activity type in Anthropic's Compliance API. One boolean reports whether the limit is being snoozed, and it is left unset when the event is a change of amount. That boolean is `ignore`, and the activity that carries it in the response of `GET /v1/compliance/activities` is `platform_spend_limit_updated`.